A program coordinator at a nonprofit works with projects in the newer projects experience. She wants daily activity for them, broken down by team or person, and needs to tell live projects from shelved ones.

The Claude API's beta Analytics API has a separate set of types for this. `BetaAnalyticsSessionProjectActivity` holds per-project activity data for a given day, for projects in the new projects experience. Two related types give the grouping and the status:

```
BetaAnalyticsSessionProjectGroupBy = "rbac_group_id" or "user_id"
BetaAnalyticsSessionProjectStatus = "active" or "archived"
```

`BetaAnalyticsSessionProjectGroupBy` is the dimension for grouping project activity: `"rbac_group_id"` for groups, `"user_id"` for individual users. `BetaAnalyticsSessionProjectStatus` has two values, so a project is either `"active"` or `"archived"`, which separates her current projects from the shelved ones.